**Q: Yesterday Claude Code told me at launch that an MCP server needed authentication. I ignored it, and today there's no message. Did it somehow sign itself in?**

The missing message doesn't mean you're signed in. Claude Code's startup notice for MCP (Model Context Protocol) authentication announces each server once. At later launches it leaves that server out of the count, and the server returns to the notice only after it has connected and then needs sign-in again.

To see where things stand, run this at the Claude Code prompt:

```text
/mcp
```

It still lists every server that needs sign-in, including those the notice has already announced and no longer counts.